**Q: New to this. Is there a recommended order of steps for building a Claude Code slash command, or do people just start typing?**

Anthropic's plugin-dev toolkit includes a command-development skill that lays out a five-step workflow:

1. Design the command.
2. Create the file.
3. Add frontmatter.
4. Test the command.
5. Refine it.

Design settles purpose, arguments and tools before anything is written. The file step produces a `.md` file with a basic prompt. Frontmatter, the YAML settings at the top of that file, comes third and starts minimal. Testing means invoking the command with `/command-name` and checking its features, and refining covers things like prompt clarity and edge cases.